**Q: Finance asked me which line items shrink when we redeem fallback credit. Does the refused call get refunded?**

The refused call is not refunded; it is billed as usual. Fallback credit, the Messages API beta (`fallback-credit-2026-07-01`) for retrying a refused Claude request on another model, changes the price of one thing only.

Here is the breakdown for your finance team:

- **Repriced:** the part of the prompt that the first model read from its prompt cache. On the retry, it is charged at the cache read price instead of being charged as a new cache write.
- **Unchanged:** the refused request.
- **Unchanged:** all of the retry's other tokens.

The saving therefore depends on how much the first model read from its cache, since the credit covers nothing beyond that.